Yusuf added his staging domain to the trusted list in his project's `.claude/settings.local.json`, restarted Claude Code, and watched the same deploy step get blocked again. He checked his `autoMode` block for typos twice and found none.

The location is the problem. In Claude Code's auto mode, the classifier that reviews tool calls doesn't read `autoMode` from project settings in `.claude/settings.json` or `.claude/settings.local.json`. Both files live in the repo directory, so a checked-in repo or a build step could otherwise inject its own allow rules.

The fix is to move the `autoMode` block from `.claude/settings.local.json` to `~/.claude/settings.json`, the scope for one developer's personal trusted infrastructure. If every developer in his organization needs the domain, it belongs in managed settings. For automation, inline JSON through the `--settings` flag or the Agent SDK provides a per-invocation override.